`activity_types[]=compliance_api_accessed` scopes a Compliance API Activity Feed query to records of calls made to the API itself.

```bash
curl --fail-with-body -sS -G \
  "https://api.anthropic.com/v1/compliance/activities" \
  -H "x-api-key: $ANTHROPIC_COMPLIANCE_ACCESS_KEY" \
  -H "anthropic-version: 2026-10-21" \
  --data-urlencode "activity_types[]=compliance_api_accessed"
```

In your client, take the activities whose `actor.type` is `api_actor` and read `actor.api_key_id` from each. That value attributes the access to a specific Compliance Access Key or Admin API key. Some calls emit no activity, so the results can have gaps.